The scope of Inference hooks file checks (beta, Claude Enterprise), which let an AI security server allow or deny claude.ai uploads, includes files that a member attaches in a chat or in a project. Chats in the unified Claude experience count, and so do uploads from Claude Desktop and the mobile apps. A plain text or code file that the app reads itself is an exception. The new version of projects isn't checked, or isn't always checked.